**Q: Lens Studio extension for Claude: can it create assets? And is it any help when my Lens breaks?**

Its Claude marketplace listing claims both abilities. For asset creation, the Lens Studio AI extension can generate three kinds of content with GenAI (generative AI): 3D models, textures, and face masks. One of the tools named in the listing is Generate Texture. For troubleshooting, the listing says the extension can debug and analyze your Lens with AI-powered insights. The extension works on Lenses for Snapchat and Spectacles, and it requires an active session of Lens Studio, with version 5.15 or later launched before installation.